`/annotate` is one of the four slash commands in PDF Viewer, a plugin on the Claude marketplace for viewing, annotating and signing PDFs. The listing describes the command this way: "Collaboratively annotate a PDF — propose markup, review together, iterate". Annotation with this command therefore has three parts: markup is proposed, it is reviewed jointly, and the process is repeated.